**An approved custom tool call that has no output yet**

A developer using the Claude Managed Agents beta (`managed-agents-2026-04-01`) may approve a paused custom tool call and expect the tool to run. Approval and execution are separate steps for custom tools, and execution belongs to the client. After sending a `user.tool_confirmation` with `result` set to `allow` for an `agent.custom_tool_use` event, the application executes the tool itself. The remaining step is to POST the output to `/v1/sessions/$SESSION_ID/events` as a `user.custom_tool_result` event.